**Did all of Montgomery County Food Bank's partner agencies cut their food spending by 40%?**

No. The 40% figure in Anthropic's case study applies to one partner agency, the first to buy its food through Montgomery County Food Bank, out of the 96 agencies the food bank serves. That agency spent 40% less to serve the same neighbors. The sourcing team had noticed that many partners still bought supplemental food from grocery stores at retail margins. It walked the agency through Claude in Excel to see what it bought, where and at what price, then compared those purchases with the at-cost prices the food bank gets from retail partners. The agency went on to buy all of its food through the food bank.